`zoom-mcp` serves as the parent MCP entry point in the partner-built Zoom plugin for Claude, according to the plugin's `zoom-general` routing skill. Whiteboard-specific MCP requests go to `zoom-mcp/whiteboard`. The skill cautions that Zoom-hosted MCP access is evolving, and notes that Zoom's docs indicate a model in which Zoom exposes product-scoped MCP servers, for example Meetings, Team Chat and Whiteboard. The plugin is in the `anthropics/knowledge-work-plugins` repository.